Who does each step, when, and what it depends on are recorded in one table of a change request from Anthropic's Operations plugin; who is told what, how and when goes in another:

```markdown
| Step | Owner | Timeline | Dependencies |
| Audience | Message | Channel | Timing |
```

Those are the header rows of the Implementation Plan and Communication Plan tables in the `/change-request` skill's template. Sign-offs appear in a third table, Approvals Required, which lists each approver with a role and status.